**Worked example: tracing MCP schema questions to their proposals**

A developer writing a Model Context Protocol (MCP) server has a list of questions about tool definitions and about elicitation, an MCP feature with schemas of its own. She wants the reasoning as well as the rules, so she turns to Specification Enhancement Proposals (SEPs). They are the primary way to propose major MCP changes, and each pairs a concise technical specification with a rationale. Every SEP she finds is Standards Track and Final, meaning finalized with a complete reference implementation.

Her first question is which schema dialect MCP uses by default. SEP-1613, created 2025-10-06, establishes JSON Schema 2020-12 in that role. For a tool's `inputSchema` and `outputSchema`, SEP-2106 of 2026-01-06 covers conformance to the same dialect.

Next she needs the format for tool names, which SEP-986 (2025-07-16) specifies. Additional metadata for implementations, resources, tools and prompts comes from SEP-973 (2025-07-15). She also notes SEP-1319 (2025-08-08), "Decouple Request Payload from RPC Methods Definition".

Three questions concern elicitation. Default values for all primitive types in elicitation schemas are the subject of SEP-1034, created 2025-07-22. Enum schemas are handled in SEP-1330, "Elicitation Enum Schema Improvements and Standards Compliance", created 2025-08-11. For secure out-of-band interactions she finds SEP-1036, on URL mode elicitation, which shares the creation date 2025-07-22 with SEP-1034.